A .NET application whose Claude API traffic is not on API version `2026-10-21` may simply have an older client library. Older major versions of the Anthropic C# SDK are each bound to the API version that was current at their own release, so their requests do not use `2026-10-21`. The first release that does use it is version 13.0.0 of the `Anthropic` NuGet package, and anything below that number belongs to an earlier major version.